**Inspecting a user's answer before an MCP server gets it**

Between the moment a user answers an MCP server's request for input (an elicitation) and the moment the answer is sent back, Claude Code gives hooks a chance to look at the answer, alter it, or stop it. The event for this step is `ElicitationResult`. It covers only responses that came from the user. If an `Elicitation` hook already answered on the user's behalf, that answer travels to the server with the `ElicitationResult` step skipped.